Reviewing traffic through the company gateway, network engineer Dana spots a header on Claude Code requests that wasn't there before. Nobody on her team changed any configuration, so she wonders whether something is wrong.

The header is `x-claude-code-managed-settings-checksum`. Claude Code 2.1.327 (November 17, 2026) added it to the gateway hint headers, the group of headers tied to `CLAUDE_CODE_GATEWAY_HINT_HEADERS`. It is sent where managed settings, the ones an administrator controls, set:

```
CLAUDE_CODE_GATEWAY_HINT_HEADERS=1
```

That condition includes organizations whose managed settings already had this value before the release. Dana's organization had turned it on earlier, which explains why the new header appeared after the update with no action from her team. An administrator who wants the header sent sets the same value in managed settings.